Anthropic does not train Claude models on enterprise data without explicit permission. That is the answer for organizations that ask about training while evaluating Enterprise Frontier Safeguards (EFS), Anthropic's beta Zero Data Retention offering for eligible organizations that use Claude's most capable models. Explicit permission is the condition for enterprise data to be used in training.